**Trimming a federation rule's claims can open it to strangers**

It may look harmless to shorten a GitHub Actions rule for Anthropic workload identity federation down to the repository and the branch. That edit is unsafe: people outside the project can trigger some kinds of events on main, and only the claim `"event_name": "push"` filters those out. The claim leaves one gap that must be closed on GitHub's side. Whatever job a push to main starts will match, so main needs branch protection. Both measures belong with any such rule made through the Claude Admin API's `client.beta.organization.federation.rules.create()` in the Python SDK, a call that takes an `org:admin` OAuth token.